# Preflight checklist: before your first Claude Tag domain entry (Python)

Work through these items before adding a domain entry, the rule in a Claude Tag Bundle that allows or blocks Claude's network requests to named hosts.

1. **Organization.** Confirm that you are in a Claude Enterprise organization, because no other kind has access to the Claude Tag API.
2. **Release status.** The API is in beta, and its beta header is `experimental-claude-tag-2026-10-21`.
3. **General prerequisites.** Meet the Claude Tag API prerequisites first. The remaining items come on top of them.
4. **Key.** Put an Enterprise Admin API key in `ANTHROPIC_API_KEY`.
5. **Scopes.** Reading entries takes `read:claude_tag`, and making changes takes `write:claude_tag`.
6. **Bundle ID.** Find the Bundle and note its ID, which starts with `capp_`.
7. **Attachment.** Attach the Bundle to every channel or workspace in which its entries should take effect.

With those in place, create the entry with the Python SDK. The Bundle ID is the first argument, `match` carries the hosts, and `action` carries the decision:

```python
import anthropic

client = anthropic.Anthropic()

domain = client.beta.organization.claude_tag.bundles.domains.create(
    "capp_011CZkZjLP1cWxj5EtMmdgbq",
    match={"hosts": ["status.example.com"]},
    action={"type": "allow"},
)

print(domain.id)
```

A block entry is created through the identical method, with `action={"type": "block"}` in place of the allow action.

Review one more point before running the allow version. By default the entry permits only `GET`, `HEAD`, and `OPTIONS` on port 443. Where the channel's environment (the sandbox Claude works in) already allows the host, the new entry can remove access, for example by refusing `POST` requests or breaking client certificates. List in `match` any method or port that has to keep working.